Anthropic's "Prompting best practices" page serves two roles for people who write prompts for Claude. It is the living reference that covers all of the prompting techniques, and Anthropic recommends it as the place to start. It also carries model-specific tuning guidance for Claude's latest models. The page is published at:

`https://platform.claude.com/docs/en/build-with-claude/prompt-engineering/claude-prompting-best-practices`